`GET /v1/organizations/claude_tag/slack_channels` finds the `id` that Claude Tag uses for a Slack channel, which is needed to attach a bundle. Its query parameters `slack_workspace_id` and `slack_channel_id` take the IDs that Slack shows. An empty `data` in the response means that the channel has to be set up first. The endpoint is part of the Claude Tag API, in beta for organizations on a Claude Enterprise plan.

```bash
curl \
  "https://api.anthropic.com/v1/organizations/claude_tag/slack_channels?slack_workspace_id=T01ABCD2EFG&slack_channel_id=C05HJKL6MNP" \
  -H "x-api-key: $ANTHROPIC_API_KEY" \
  -H "anthropic-version: 2026-10-21" \
  -H "anthropic-beta: experimental-claude-tag-2026-10-21"
```